An events coordinator wants a summary of three Slack channels and copies their names from different places. One has a hash sign in front, one doesn't, and there are stray spaces around the commas. He wonders whether he has to tidy the list first.

He doesn't. The channel-digest command of the partner-built Slack plugin, in the GitHub repository anthropics/knowledge-work-plugins, takes a comma-separated list of channel names as its argument, which the command file refers to as `$ARGUMENTS`. Its first step tells Claude to parse that argument into individual names and to strip any leading `#` and whitespace from each one.

Suppose he supplies this:

```
#venues, catering ,  #speakers
```

The instructions reduce it to three names: `venues`, `catering` and `speakers`. Commas are what separate one channel from the next, so he needs to keep those in place.